**Q: My server receives whatever the person typed into the chat box. Do I just hand that to Claude on Vertex AI as a bare string, and what shape does the answer come back in?**

With Claude on Google Cloud's Vertex AI, the input travels as a message. Your server places the person's text, for example "What is quantum computing?", inside a "user" message, and that message goes into the list of messages sent to the API. The messages list is one of the fields every request must include.

The reply mirrors this structure: the text Claude generates comes back inside an "assistant" message. Your server then forwards that generated text to your web or mobile app, which displays it in the chat interface.